Moving an existing Claude call from live traffic to asynchronous processing calls for a short audit. Vision input, tools and caching can stay, like most Messages API features. Remove any `stream`, `speed` or `fallbacks` setting and any `max_tokens: 0`; a matching method on the Java SDK builder does not make them allowed. Also remove async tools: the wait tool, and `status` on a `tool_result`. Those are the restrictions on a request inside a Message Batches API batch.